**Key is enabled, but the service holding it can't be reached. Can Anthropic still decrypt?**

Nobody revoked or disabled anything, so I assumed decryption carries on.

**Answer:** An enabled key isn't enough if the key management service is unreachable. With a customer-managed key (CMEK) on Claude Platform, Anthropic encrypts your data using a key you hold in AWS KMS, Google Cloud KMS or Azure Key Vault. During an outage, requests can keep succeeding for up to an hour. Once the key stops working, Anthropic can't decrypt what it protects until the service can be reached again. What's already stored stays unchanged, so work on restoring access to the service. You get CMEK through Enterprise Frontier Safeguards (in beta) or Enterprise Data Controls.